**Doubling the event read limit by adding memory**

Moving a self-hosted Claude Managed Agents server from a 6 GiB to a 10 GiB memory limit takes its default event read limit from 1 GiB to 2 GiB. The Docker Compose `cma-server` container starts lower, at 512 MiB, because it has no memory limit by default. Memory is the value to increase when sessions must last longer. The read limit has its own setting, `limits.max_event_read_bytes`, but increasing that by itself risks running the server out of memory.